Turning an idea for an email into a polished, ready-to-send campaign is the purpose that one Claude marketplace listing claims for its app. That listing carries the three-word tagline "Chat.Preview.Send." and is found at claude.com/marketplace/plugins/constant-contact. The app it presents is Constant Contact, which a user can add to Claude from that page.